**Text travels as a block inside an event inside an array**

Asking an agent to list open tasks starts with a text block, `{"type": "text", "text": "List the open tasks."}`. In the beta Claude Managed Agents API, that block joins the `content` array of an event typed `user.message`. The event then joins an array called `events`, and the object holding that array is the SendEvents request body.

```json
{
  "events": [
    {
      "type": "user.message",
      "content": [
        { "type": "text", "text": "List the open tasks." }
      ]
    }
  ]
}
```